**Q: We told Claude to answer in three sentences at most, and our Claude API spend dropped. Anything to check before we ship it?**

Check how much shorter the replies became. A brevity cap, which is an instruction limiting reply length, saves money by producing shorter answers. The saving and the lost content are therefore the same change, which makes this a tradeoff against reply quality and not a free win.

Compute the median reply length on your eval before and after the cap, and put that change next to the cost saving when you present the result. Whoever owns the product can then decide whether the shorter replies are acceptable for the money saved. A cost number shown alone hides the part of the decision that affects what your users read.